**Planning a review that depends on written notes**

A company that makes a bird-identification app is on a HIPAA-ready Enterprise plan. Its developer drafts a routine for security reviews: set each control's status in claude.ai, then type two sentences of justification beside it.

The first step works as planned, and the second usually will not. Setting a status on the Security posture page creates an attestation, a record of how the organization stands on the control. On a HIPAA-ready Enterprise plan, Anthropic stores the attestation's fields, including its value of Completed, Accepted risk, or Failed. The comment, the written answer saved with an attestation, usually cannot be saved on this plan, so the routine should put justifications somewhere else.

Any comment that did get saved is stored, and the plan does not shorten how long it or the fields are kept.